`aws_profile` names the AWS profile given to a Bedrock client in the `anthropic` Python SDK. In 1.x the profile is now honoured for region lookup. If it has a region configured, that satisfies the 1.x requirement that `AnthropicBedrock` and `AsyncAnthropicBedrock` have a region. The profile is checked after `aws_region=` and after the `AWS_REGION` / `AWS_DEFAULT_REGION` environment variables.

```python
import anthropic

# "staging" is an AWS profile with a region configured
client = anthropic.AnthropicBedrock(aws_profile="staging")
```